**`description` counts as much as `input_schema`**

The `description` field of a tool is part of what Claude's preserved thinking compares. On models that run the prefix check, such as Claude Fable 5.1, the Claude API verifies that the conversation before each replayed `thinking` block is unchanged, and it treats a tool as one whole definition made of its name, description and `input_schema`. Reword the description of a single tool mid-conversation and every thinking block minted before that edit is invalid. The finding is `prefix_binding_mismatch` with `pattern=tool_schema_changed`.